**Page titles in Confluence Cloud**

A Confluence page title is unique within its space. The confluence-api skill's endpoint reference, in Anthropic's claude-tag-plugins repository, states the consequence for the Confluence Cloud REST API: creating a page whose title already exists in that space returns `400`, with the message "A page with this title already exists". In the v2 API, pages are created with `POST /api/v2/pages`, whose body includes the `spaceId` and `title` fields.